An on-demand Claude Code runner should never come up while the egress rule for the self-hosted Agent Proxy (public beta) is absent, once you have applied that rule. On Kubernetes, you enforce this by checking for the policy before each start. Grant the orchestrator's account `get` on `networkpolicies` in the namespace where runners live, then run this command, which allows 10 seconds and exits 1, a retryable status, if the lookup fails or times out:

```bash
timeout 10 kubectl -n claude-runners get networkpolicy claude-runner-egress >/dev/null || { echo 'egress policy check failed or timed out' >&2; exit 1; }
```

The command belongs in your `spawn-runner` hook.